Devon, a gallery technician, is preparing several generative pieces for a kiosk and needs to know which parts of the page will stay the same from one artwork to the next. Anthropic's algorithmic-art skill, from the anthropics/skills repository, has Claude build each viewer from `templates/viewer.html` and splits that file into fixed and variable sections.

Claude is told to keep these fixed sections exactly as shown:

- the header
- the sidebar structure
- Anthropic colors and fonts
- the seed controls
- the action buttons

Only the variable sections, which are marked in the file's comments, are to be replaced: the algorithm, the parameters, and the UI controls for those parameters. Under these instructions, what differs between Devon's pieces is the p5.js code and its tunable settings. The skill treats the template as a foundation to build on rather than rebuild.